Computer use has no sandbox between Claude and the user's desktop, apps, and browser; Claude clicks, types, and navigates them directly. Anthropic's system scans for signs of prompt injection, and the user can stop Claude at any point, but no safeguards are perfect. Anthropic recommends starting with trusted apps and simple tasks like research or organizing, writing specific prompts, and monitoring Claude's work, especially early on. The feature is in beta in Claude Cowork and Claude Code on Pro, Max, and Ultra plans, in Claude Desktop for macOS and Windows.